The `sandbox.allowNestedUserNamespaces` setting in Claude Code comes with advice from Anthropic: "Turn it on only where you need it." The setting lets sandboxed commands on Linux create user namespaces, which tools like Chromium require. Anthropic calls the tradeoff a real one, because code from a sandboxed command can end up running outside the sandbox while the setting is on.